**How `ant` resolves a field set in both places**

Merging lets one `ant` CLI command take a JSON or YAML body on stdin along with flags. For a top-level scalar or array field given twice, the flag wins, and an array is replaced whole. Object fields follow no dependable rule: for something like `model` on the beta command `beta:agents create`, the winner can depend on the `ant` version. Set each object on one side only.

```sh
# model appears as a flag, so the body leaves it out
ant beta:agents create --name "Researcher" --model '{id: claude-sonnet-5-6}' <<'YAML'
system: "@./prompts/researcher.txt"
YAML
```